**Recording a loop's starting state in one file**

A loop needs to know where its counter begins, when to stop, what phrase means success, when it began, and what prompt to repeat. The ralph-loop plugin for Claude Code stores the first four as YAML frontmatter (`iteration: 1`, `max_iterations`, a quoted `completion_promise`, and a `started_at` timestamp from `date -Iseconds`) and puts the prompt below as the markdown body. All of it is written in a single heredoc:

```bash
cat > ".claude/ralph-loop.local.md" <<EOF
---
iteration: 1
max_iterations: $MAX_ITERATIONS
completion_promise: "$COMPLETION_PROMISE"
started_at: "$(date -Iseconds)"
---

$PROMPT
EOF
```

That command belongs to `scripts/setup-ralph-loop.sh`, as documented in the plugin-dev plugin-settings reference.